A solo founder has three saved prompts in Claude Code: a quick, simple chore, a routine workflow and a complex analysis of her system. She would like each one to run on a model that suits it, whichever model the conversation is using.

The `model` field in a slash command's YAML frontmatter specifies the model that executes the command. It is a string, `sonnet`, `opus` or `haiku`, and by default the command inherits from the conversation. The command-development skill in Anthropic's plugin-dev plugin suggests `haiku` for fast, simple commands, `sonnet` for standard workflows and `opus` for complex analysis.

For the quick chore, she puts this at the top of the command's Markdown file:

```yaml
---
model: haiku
---
```

Following the same suggestions, the routine workflow gets `model: sonnet` and the analysis gets `model: opus`.